**matchApAr and syncSpecificTransactions**

`matchApAr` is the TRES mutation that the `tres-invoice-bill-matching` skill in the TRES Finance plugin uses to match a sub-transaction with an ERP invoice or bill. `syncSpecificTransactions` is the mutation it uses to sync transactions to the connected ERP. Each runs only after an explicit yes from the user.

```graphql
mutation Match($entityType: String!, $matches: [SubTxMatchInput]!) {
  matchApAr(entityType: $entityType, matches: $matches) {
    results { subTxId entityId depositAccountId }
  }
}
```

```graphql
mutation Sync($txIds: [String]!, $entityType: String!) {
  syncSpecificTransactions(transactionIds: $txIds, entitySourceType: $entityType) { status }
}
```